Mapping an unexpectedly typed response value onto an application's own class starts from the property's raw JSON in the Anthropic Java SDK. After fetching it as a `JsonField` through an underscore-prefixed method such as `_id()`, code can test for a string, a number or a boolean with `asString()`, `asNumber()` or `asBoolean()`. When the Claude API sent something other than the documented type, the route to a custom class (`MyClass` below) is `convert(...)` mapped over `asUnknown()`.

```java
JsonField<String> id = client.messages().create(params)._id();

Optional<MyClass> custom = id
    .asUnknown()
    .map(value -> value.convert(MyClass.class));
```